**Okta's Cross App Access sandbox (xaa.dev)**

Okta's Cross App Access sandbox, at xaa.dev, is a development tool for builders adding Enterprise Managed Auth to a Claude connector. Enterprise Managed Auth, available on Claude Team and Enterprise plans, has the connector's authorization server exchange a signed identity assertion for an access token. Pointed at that authorization server, the sandbox exercises the JWT bearer grant and metadata discovery, and it needs no Claude organization. End-to-end testing from a Claude organization comes afterward.